# Design note: session transcripts and data handling for workflow runs

**Scope.** This note records how data is handled when a Claude Managed Agents session uses dynamic workflows, the beta feature with which an agent writes programs (workflows) that run many agents and merge their results. The agents of a workflow run work in threads of the session.

**State.** A Managed Agents session is a stateful resource. Its transcript persists until you delete it, so the end of a workflow run does not remove the transcript. An application that wants old transcripts gone has to delete them itself.

**Eligibility.** Two statuses apply:

| Item | Status | Detail |
| --- | --- | --- |
| Zero data retention (ZDR) | Not eligible | Self-hosted Managed Agents under Legacy ZDR is the exception |
| HIPAA | Not eligible | Covers all Managed Agents sub-features |

The ZDR exception has two conditions in it: the Managed Agents setup is self-hosted, and it is under Legacy ZDR. Outside that case, dynamic workflows are not ZDR eligible. The HIPAA status reaches dynamic workflows and workflow runs because they are sub-features of Managed Agents.

**Endpoints covered.** These statuses apply to three endpoints:

* `/v1/agents`
* `/v1/sessions`
* `/v1/environments`

**Consequence for the design.** A data inventory should record all three endpoints with the same entry: not eligible for HIPAA, and not eligible for ZDR unless the setup is self-hosted Managed Agents under Legacy ZDR. Switching the agent's `workflows` setting off stops the agent from writing workflows, but the statuses remain, since they belong to Managed Agents as a whole.